**`SendClosedCaption` in the Windows Zoom Meeting SDK**

`IClosedCaptionController::SendClosedCaption` sends a manually typed closed caption (CC) into a meeting. The captions and transcription guide in the Zoom plugin (anthropics/knowledge-work-plugins) notes that the call only works for a user who has been assigned the CC privilege. Its example, in which `g_captionController` is the meeting's `IClosedCaptionController*`, reads `SDKERR_NO_PERMISSION` as having no permission to send captions.

```cpp
void sendManualCaption(const wchar_t* captionText) {
    if (!g_captionController) return;
    
    // Only works if you have been assigned CC privilege
    SDKError err = g_captionController->SendClosedCaption(captionText);
    if (err == SDKERR_SUCCESS) {
        std::cout << "Caption sent" << std::endl;
    } else if (err == SDKERR_NO_PERMISSION) {
        std::cerr << "No permission to send captions" << std::endl;
    }
}
```